**Decision guide: does the Shoptet Sales & CRO Skills - Automations.app plugin cover your task?**

The Claude marketplace lists a plugin named Shoptet Sales & CRO Skills - Automations.app, which contains ten Shoptet skills. The questions below compare a task with the coverage that its marketplace listing claims.

*Are you reviewing a Shoptet storefront or testing conversion?* Storefront audits and conversion testing are both among the areas the skills address.

*Is the work about products and how they are listed?* The plugin's description names product variants and shopping feeds.

*Does the question involve orders or discounts?* Checkout and shipping are covered, and so is coupon profitability.

*Are you collecting signups or planning customer email?* Opt-in capture and lifecycle email are both included in the ten skills' scope.

*Do you work with Multishop?* It is named in the listing as one of the covered areas.

*Will you need anything from Poptin?* According to the listing, Poptin's add-on is optional for relevant signup workflows. Someone considering the plugin for a signup workflow can therefore treat that add-on as a choice, since the listing does not present it as a requirement.

A task that matches one of these areas falls within what the listing says the plugin's ten Shoptet skills are for.